Malnutrition, immunization, contraception, cash assistance, anticipatory action, early education, infectious disease control, violence prevention, social work and crisis are the global practice areas that headquarters technical units drive at the International Rescue Committee (IRC), according to Kristy Crabtree in a Q&A with Anthropic. When a priority project has found that technology could help drive, deliver, measure or scale its program, the global practice leads work on it with the team that Crabtree leads, Technology for Programs.